`claude_code.api_error` is the OpenTelemetry event that Claude Code logs when an API request to Claude fails. Its `event.name` attribute is `"api_error"`. Besides the standard attributes, it carries `event.timestamp` (ISO 8601), `event.sequence` (a per-process counter for ordering events), `model`, `error` with the error message, `duration_ms` with the request duration in milliseconds, `request_id`, `speed`, `query_source` and `effort`. Claude Code exports it through the logs/events protocol, so telemetry and a logs exporter need to be enabled:

```bash
export CLAUDE_CODE_ENABLE_TELEMETRY=1
export OTEL_LOGS_EXPORTER=otlp
```